**I always thought Claude's Rate Limits API was view-only. Can I actually cap one team's workspace with it?**

You can. The Rate Limits API does two jobs: it reads the rate limits configured for your organization and its workspaces, and it sets rate limits on workspaces.

Your platform matters, however. On Claude Models on Google Cloud (Anthropic managed), the Rate Limits API endpoints listed as callable are the two that read limits:

```
GET /v1/organizations/rate_limits
GET /v1/organizations/workspaces/{workspace_id}/rate_limits
```

Send those to the Google Cloud organization-level base URL with that platform's credentials. On Claude Platform on AWS, the Rate Limits API isn't among the available Admin API endpoints.